Phase 5, Comparative Assessment, of the Optimization Function Selection reference in Anthropic's bio-research plugin (scientific-problem-selection skill) holds that comparing projects is valuable even if absolute impact is hard to estimate. Its exercise sets the scientist's project beside two alternatives, taken from the literature or hypothetical. A table records each project's evaluation framework, its X-axis score and Y-axis score on that framework's two measures of impact (Low, Medium or High, each with reasoning), and an overall assessment.